**Q: I've got money spread over several accounts and I honestly lose track of what I spend. Would the Moneytree plugin for Claude only show me one account at a time?**

No. According to its Claude marketplace listing, Moneytree shows exactly where your money goes across every account. The listing files this under the heading "Track spending and save", and it ties the two halves together: seeing where the money goes lets you cut back on what you don't need. Moneytree is a plugin that you connect to Claude to gather your finances in one place, so the view of spending across accounts is something you explore by asking questions.